Priya runs IT for a logistics firm and is rolling out the Claude desktop app to two hundred laptops. Her draft plan has someone changing settings by hand on each machine, and she wants to know where else those settings can come from.

Claude Desktop on 3P (third-party deployments) is configured through managed-configuration keys, such as `managedMcpServers` or `artifactsEnabled`. A key can reach the app in three ways: set in an MDM (mobile device management) profile, set in the local configuration file, or returned from a bootstrap server. That default holds unless a label in the key's own entry says otherwise, so Priya checks each entry before choosing a route. An Admin Console badge on a key marks one more kind of deployment that the key also works with. Some keys, such as `deploymentMode`, have no badge.